The FDA clinical protocol template of the clinical-trial-protocol skill, published in Anthropic's anthropics/healthcare repository, states in Section 3 that "Primary and secondary endpoints should be adjusted for multiplicity," that is, for the testing of more than one endpoint. It adds a condition for secondary endpoints: if a claim is sought for them, the statistical plan for multiplicity adjustment should be aligned with those objectives.